Lift-gate counts from a ski resort are already uploaded through the Files API, and the developer holds the upload result in `file`. What remains is to start a crowd-forecasting agent with that table available and to tell it where to look.

Claude Managed Agents (beta, header `managed-agents-2026-04-01`) takes files at session creation through the `resources` array, called `Resources` in C# and Go. A file entry has a `type`, a `file_id` and a `mount_path`, and the array sits beside `agent` and `environment_id`. In Python:

```python
session = client.beta.sessions.create(
    agent=agent.id,
    environment_id=environment.id,
    resources=[
        {
            "type": "file",
            "file_id": file.id,
            "mount_path": "/data.csv",
        },
    ],
)
```

The `mount_path` is rooted under the session's uploads directory, so the agent reads this table at `/mnt/session/uploads/data.csv`. The mounted file is a read-only copy.